**Troubleshooting: Claude Code shows API charges although you have a Pro, Max, or Ultra plan**

*Symptom:* You hold an individual Claude subscription, yet your Claude Code work is billed as API usage.

*Check 1: an API key in the environment.* When the `ANTHROPIC_API_KEY` environment variable is set on your system, Claude Code uses that key for authentication in place of your Claude subscription. This holds for Pro, Max, Ultra, Team, and Enterprise plans. The result is API usage charges, and the usage included in your subscription isn't what gets spent.

*Check 2: you accepted API credits.* Claude Code presents API credits as an option for continuing. Choosing them bills your usage at standard API rates, which are distinct from Pro, Max, and Ultra pricing. To remain strictly inside your plan allocation, decline that option when it appears and let the usage period reset before you continue.

*Check 3: credits were purchased automatically.* Auto-reload is an optional Claude Console feature that adds API credits when the balance runs low. It applies to Claude Code only once you have chosen to use API credits. Claude Code doesn't manage it, so review or change it in the Console Billing settings.

*Related symptom:* Claude Code doesn't show the option to authenticate with your preferred account. Log out fully with `/logout`, then update:

```
claude update
```

Restart the terminal completely, then launch Claude Code again and select the correct account:

```
claude
```